Go programmers used to writing `result, err :=` need a different habit when opening a Claude stream. The call yields only the stream, and any error is collected later, from `stream.Err()`, once iteration is over.

```go
stream := client.Messages.NewStreaming(ctx, params)
defer stream.Close()
// loop with stream.Next() and stream.Current()
if err := stream.Err(); err != nil { log.Fatal(err) }
```

The inputs are a context, for which `context.Background()` works, and an `anthropic.MessageNewParams` holding the request. The method with this shape is `client.Messages.NewStreaming` in the Claude API Go SDK.